The configuration interaction audit of the Claude Security plugin handles non-boolean options by reducing them to security-distinct value classes. Enums become enum value classes, and numbers become boundary and sentinel values such as zero, unlimited or empty. With those classes in place, the condition under which an enforcement point's security check runs yields a truth table. The audit tells Claude to evaluate that table exhaustively, on the grounds that it is small: real guards reference few options.